**Putting one environment on the new API**

To get a single self-hosted Claude Managed Agents environment on GKE onto Agent Sandbox `v1beta1`, work in the top directory of the archive for your server's release. Its warm pools are removed, its sandbox chart is upgraded, and its dispatcher (the process that gives each session a sandbox pod) is restarted along with any egress gateway.

```bash
kubectl -n cma delete sandboxwarmpools --all
helm upgrade cma kubernetes/chart --namespace cma -f cma-values.yaml --wait
kubectl -n cma rollout restart deployment
```

Repeated with the namespace, Helm release, values files, and `--set` options of every environment, this is step 3 of the move.